**My agent got a tool result saying "Permission to use bash has been denied." Nobody on our side rejected anything. Where did it come from?**

That text comes from the server. In Claude Managed Agents, a tool under the `auto` permission policy has each call evaluated server-side, and a call judged high-risk does not run. The agent instead receives an error tool result, `Permission to use {tool_name} has been denied.`, with `is_error: true`.

Two things follow. The session keeps running, so there is nothing to restart. And the denial is final from your client's side: you cannot override it, and a `user.tool_confirmation` event sent for the denied call is rejected with a 400, because only events whose `evaluated_permission` is `"ask"` accept a confirmation.